**Q: When reviewing the Anthropic Rust SDK, should I suggest input validation where it's missing?**

Generally not. REVIEW.md in anthropic-sdk-rust tells reviewers not to report a missing runtime check of an API response, a missing runtime type check of input the caller's types cover, or missing client-side validation. It also says not to suggest one as an idiom or for robustness.

There are two exceptions: a value that decides a security or permission question, and reading into an error body that may not be an object, where that read would otherwise throw, though the fields it reads still pass through as-is.

The same "Don't report these" list also covers what an application can do to its own process, credentials or telemetry.